**Q: If I forget to set the environment variable for a downstream credential, does the Claude Tag gateway sample just pass the request along without it?**

No, it rejects the request. The Claude Tag Custom Gateway sample (GitHub repository anthropics/claude-tag-wif-gateway-sample) fails closed everywhere, meaning that any missing or failed check ends in a rejection. Five cases are named: no token, a bad token, an agent with no mapping in the config, an unknown service, and a missing downstream credential like yours.

Don't expect the response to tell you much. Error responses are generic and never echo the contents of the token. The gateway's authorization log, which records each authorization decision, includes a subject only when it came from a token that verified.